**Backup and verification failures when Claude Code edits a Zed keymap**

A duplicated key inside a keybinding block can make the merged Zed keymap fail Claude Code's check that it is valid and carries the new binding. Claude Code then throws the merged result away, and `/terminal-setup` reports `Couldn't update your Zed keymap, so it was left unchanged.` A separate failure happens when the `.bak` copy that belongs next to `keymap.json` can't be made. Without that backup Claude Code makes no edit, and the report is `Couldn't back up your Zed keymap; not modifying it.`